To seed a demo of a hiking trail finder, a developer scripts an opening exchange in which Claude seems to have looked up three trails already. The trail descriptions go into the scripted Claude turn, and the Messages API refuses the request.

The descriptions are `search_result` blocks, citable text with a source and a title. These blocks can appear only in user messages, including inside tool results, and an assistant message that contains one is rejected. The simplest repair moves them to the user turn:

```json
{
  "role": "user",
  "content": [
    {
      "type": "search_result",
      "source": "https://trails.example.com/ridge-loop",
      "title": "Ridge Loop Trail",
      "content": [{ "type": "text", "text": "The loop is 6 km with one steep climb." }],
      "citations": { "enabled": true }
    },
    { "type": "text", "text": "Is this trail good for beginners?" }
  ]
}
```

To script a lookup instead, the assistant turn holds a `tool_use` block, and the next user message returns the trails in a `tool_result`. Managed Agents accepts only the tool result placement.